**Q: Which OpenSciEd conventions does `k12-lesson-plan-creation` carry into a plan?**

For teachers it treats as "OSE-confirmed" (showing signs of using OpenSciEd), the science reference of Anthropic's skill prescribes OpenSciEd format and language throughout, on top of the grade-band structure:

- Learning targets read "Students will figure out…" or "Students will use [SEP] to [DCI/CCC]", where the brackets stand for a science and engineering practice and a disciplinary core idea or crosscutting concept.
- A driving question is posted and returned to at lesson close.
- Consensus model revision is the primary explanation-building move.
- A class tracking board or "what we know / what we're still figuring out" is updated each lesson.
- Claim–Evidence–Reasoning (CER) is the formative writing structure.